**From Sale to Bank Deposit: A Timeline**

A sale and its bank deposit often fall on different dates. The settlements reference used by the month-end-prep skill, part of Anthropic's Small Business plugin, describes when money from PayPal and Square reaches the bank and how much date difference reconciliation with QuickBooks allows.

**The transaction date.** A Square user who has Square Instant Transfer may see funds arrive on the same day as the transaction. This is the exception and depends on having that feature.

**The next business day.** Square's default is for funds to arrive one business day later.

**Several days later.** PayPal batches its payouts. The reference gives the example of a sale on April 28 that may not deposit until May 2. For this reason PayPal records are matched to QuickBooks bank entries by deposit date and not by transaction date.

**The following month.** PayPal transactions whose `transaction_info.transaction_status` is `F` (Funds on Hold) have not been deposited. They are noted separately and will appear in next month's settlement. The statuses that are used are `S` (Success) and `P` (Pending), and no others.

**At reconciliation.** Each processor deposit in the target month is tested against QuickBooks deposits. It is marked RECONCILED when a QuickBooks deposit is less than USD 0.50 away from the processor's net amount and is dated no more than 2 days from the processor's arrival date. The two-day window is measured from arrival at the bank, and both the amount test and the date test must pass.